**Q: I'm new to Claude Tag. If I type `@Claude !fast` inside a Slack thread, what does it apply to? Does Claude have to be in the thread already? What about DMs?**

Each thread Claude takes part in runs its own session, holding that one conversation, and `!fast` sent in a thread changes that thread's session.

In a channel thread, Claude doesn't need to be there yet. The command starts the thread's session in fast mode (faster output, higher cost per token) and handles the model as usual: a model such as Sonnet is switched to the newest Opus model you can use. Your next request then runs fast from the start, provided that Opus version supports fast mode.

Direct messages are stricter. There, `!fast` works only inside a thread where Claude is already working.